**Q: If `system` and `tools` are locked after the first reply, are they locked on a fork of my Claude message thread too?**

Not right away. A fork made with `thread.fork()` in the SDK helper for message threads (beta header `message-threads-2026-08-12`) sends nothing at first, and its first turn is a new create request with the full conversation. Until that turn goes out, `thread.update(...)` on the fork can set a new `system`, new `tools`, or a new value for a fixed field, one that the API otherwise holds constant for the thread.

One exception matters. The fork retains the thinking blocks. When you change `system` or `tools` on a model with preserved thinking, skip the fork: start the new thread from `thread.params` and leave the thinking blocks out.